**`/design-sync` and artifacts with feature-flag fetching off**

`/design-sync` can publish a design system as an artifact from Claude Code, but not while feature-flag fetching from Anthropic is off. The exception requires v2.1.334 or later and fetching turned off with `DISABLE_TELEMETRY`, `DO_NOT_TRACK`, or `CLAUDE_CODE_DISABLE_FEATURE_FLAGS`; the other `/design-sync` requirements must be met as well. Separately, a session with fetching off can't have Claude read another organization's public artifact.